# Sorting exercise: eight prompts, two piles

An assistant built on `claude-opus-5-6` includes the Claude API's code execution tool in every Messages API request. Offering the tool does not force its use: the model first weighs whether code would help, and only then works in the secure sandbox and reports back with calculations, charts or analysis. Sort each prompt into "runs code" or "answers directly" before reading the key.

1. What is 12 times 8?
2. Multiply two 30-digit integers and give every digit.
3. Translate "good morning" into Italian.
4. Simulate 10,000 rolls of two dice and chart the totals.
5. How many centimeters are in three meters?
6. Write a limerick about a lighthouse.
7. Parse this log file and count the entries per hour.
8. Execute a bubble sort on this list and show the result.

**Runs code: 2, 4, 7, 8.** Prompt 2 is non-trivial math, a category that covers large numbers, many steps and precision-sensitive results. Prompt 4 combines simulation with visualization. Prompt 7 is file parsing and data analysis. Prompt 8 is algorithm execution, and it also uses "execute," one of the explicit verbs, together with "run" and "compute," that lead the model to run code.

**Answers directly: 1, 3, 5, 6.** Simple arithmetic, simple translations, simple unit conversions and creative requests need no code. Well-known math facts and factual or conversational questions belong in this pile as well.

**A ninth prompt that fits neither pile cleanly:** "Is the average of 14.2, 15.9 and 13.7 above 14.5?" It is short, yet the user may want the figure checked. For a borderline request like this, wording settles the matter, so ask explicitly by adding a phrase such as "run code to verify this."